Reading all the transcripts from an eval of a Claude-powered HR policy chatbot takes one developer an afternoon, and a week later she cannot recall why a given prompt edit was made.

Hill-climbing with Claude Code hands the reading to an analyzer subagent that sees only train cases, the ones set aside for inspection. It scans the scores first to pick which transcripts to open, and it may read however it likes. It can sort by the target metric, diff low scorers against high scorers, correlate across metrics, or spot cases stuck flat across rounds. It returns a proposed change with a short rationale that cites the specific traces motivating it. That rationale is saved to `vN/change.md` in the round's directory, so each edit to the chatbot has a written reason tied to real conversations.